`computer_toolset_20260801` is the toolset that provides computer use on Claude Haiku 5.5. It replaces `computer_20250124`, the tool that Claude Haiku 4.5 uses with the `computer-use-2025-01-24` beta header and that causes a 400 error on Claude Haiku 5.5. Migrating Messages API code means removing that header and swapping the `tools` entry for this one:

```json
{"type": "computer_toolset_20260801"}
```

The remaining request and agent-loop changes are the ones that apply when migrating from `computer_20251124`.